**Q: My understanding is that the Taktile connector for Claude only reads from Taktile and can't author any logic. Correct?**

No, it can author logic too. With the Taktile connector from the Claude marketplace, you can build and edit draft decision logic in Taktile, the platform that financial services teams use for automated decisions. That includes AI steps within the logic. You can also build and edit schemas and test data. Note the word "draft": the capability that Taktile's listing describes is "Build and edit draft decision logic, including AI steps, plus schemas and test data," so the building and editing it promises concerns drafts.